**Q: I set `chatTabEnabled` and `coworkTabEnabled` to `false` in our Claude Desktop profile. That keeps Unified Claude switched off, right?**

It doesn't. In current versions of Claude Desktop, Unified Claude is on by default, and that default holds even when the deployed profile sets any of these keys to `false`:

- `chatTabEnabled`
- `chatAdvancedFileAnalysisEnabled`
- `coworkTabEnabled`

So an MDM profile with one, two, or all three of those keys at `false` still leaves Unified Claude on by default on the devices that it targets. Plan your rollout on current versions with that default in mind.